**Line by line: provisioning a Managed Agents environment from Rust**

An environment in Managed Agents (beta) is the place where an agent's sessions run. This snippet, written for the Anthropic Rust SDK, creates a cloud environment with limited networking and one permitted host.

```rust
use anthropic::types::beta::environments::{
    BetaCloudConfigParams, BetaLimitedNetworkParams, EnvironmentCreateParams,
};

let network = BetaLimitedNetworkParams::new().allowed_hosts(["api.example.com"]);
let params = EnvironmentCreateParams::new("my-dev-env")
    .config(BetaCloudConfigParams::new().networking(network));
let environment_id = client.beta().environments().create(params).await?.id;
```

**The `use` block.** All three types come from one module, `anthropic::types::beta::environments`.

**`let network`.** `BetaLimitedNetworkParams` describes limited networking. Any host that the agent has to reach is named in `.allowed_hosts([...])`. The host shown is a placeholder for one of your own.

**`let params`.** Read this statement from the inside out. The network value is given to `.networking(...)` on a new `BetaCloudConfigParams`, and that cloud configuration is given to `.config(...)` on `EnvironmentCreateParams`, which received the environment's name in `new`.

**`let environment_id`.** The `create` call is async, so it is awaited, and `?` propagates a failure. The returned value has an `id` field that holds the environment's ID. Agents follow the same shape: `client.beta().agents().create(params).await?` also returns a value whose `id` field is the ID to keep.

**Where the snippet belongs.** The recommended way to manage environments and agents is to define them in version-controlled files and sync them with the `ant apply` command. If your project has to create them in Rust instead, run code like this during setup, and save the resulting IDs somewhere that the rest of the application can read them later.